To make Claude reconsider after each database query, the builder of a sales-forecasting agent inserts a fake user message saying "reflect on that result" between steps. The trick clutters the history, and she wants a cleaner route.

Interleaved thinking in the Claude API does this job. It lets Claude think between tool calls, including right after it receives tool results, so the agent can weigh one query's rows before choosing the next query. Without it, Claude answers tool results with text only and does no more thinking until the next `user` message, which is why her workaround appeared to help. How she gets it depends on the thinking mode. On a request that uses adaptive thinking, where Claude determines its thinking allocation dynamically, interleaving is automatic. With manual extended thinking, support depends on the model, so she needs to confirm it for the model she calls.